`reranker_fn(docs, query_text, k)` is the Python re-ranker function pattern in the Claude Academy course on Claude with Google Cloud's Vertex AI. It has Claude reorder search results.

```python
def reranker_fn(docs, query_text, k):
    joined_docs = "\n".join([
        f"""
<document>
<document_id>{doc["id"]}</document_id>
<document_content>{doc["content"]}</document_content>
</document>
"""
        for doc in docs
    ])
    # Build prompt with user question and documents
    # Send to Claude with JSON response format
    # Parse and return reordered document IDs
```

The function first wraps each document's id and content in tags and joins the documents with newlines. The three comments mark the remaining work: prompt construction, the request to Claude, and returning the parsed IDs.